One cause of reluctance went uncaptured by evaluations aimed at real-world long context retrieval, according to Anthropic: a sentence that seems out of place within a longer text. Faced with such a sentence, Claude 2.1 was, in Anthropic's view, far more hesitant to respond and more prone to say the given context did not allow an answer. Anthropic drew this conclusion in December 2023 from its Viaweb test, where the model correctly answered from a line that had always been part of Paul Graham's essay about Viaweb.